**Q: When I added our CA to a Claude Enterprise MCP tunnel I used a fingerprint one-liner. Is a different one needed to confirm later that the CA is still active?**

It's the same OpenSSL 3 command in both tasks. Run it in the directory that holds `ca.crt`, the certificate of your certificate authority (CA):

```bash
openssl x509 -in ca.crt -noout -fingerprint -sha256 | cut -d= -f2 | tr -d : | tr A-F a-f
```

The output is the SHA-256 fingerprint. When adding the CA, you compare it with the full fingerprint in the row that the Owner just added. When checking a server certificate later, an Owner finds it under **Certificates** on the tunnel's page.